When an async tool call's work is done without an error, your application can close the call in two equivalent ways on the Claude Messages API. (An async call is one first answered with a running result.) One way is to send a `tool_result` block that omits both `status` and `is_error`. The explicit way is to set the block's `status` to `"completed"`. Either form is read as the end of the call.